Teams rely on Dremio's semantic consistency and performance for analytics and BI (business intelligence), and Dremio claims that AI agents can benefit from those same two qualities. Agents get them, by the company's account, when they reach lakehouse data through its Model Context Protocol (MCP) server. Dremio makes this statement on the Claude marketplace page for Dremio Cloud.